Every inference call a client such as Claude Code makes during a session on a user's machine is the raw material for what compliance reviewers later read. From those captured Claude API calls, the platform rebuilds the prompts, the assistant's text, the tool calls, and only the textual part of each tool result. Size truncation aside, the wording matches what was sent, which means a password or URL in a prompt stays visible and unredacted. Claude Enterprise organizations retrieve this record as the local session transcript through the Claude Compliance API.